**Q: If I give Claude's TypeScript SDK a plain JSON schema, do I lose type safety on the result?**

You keep it when the schema is declared inline with `as const`. The `jsonSchemaOutputFormat()` helper passes a plain schema to `client.messages.parse()` for structured outputs, and TypeScript infers the type of `response.parsed_output` from it. Take this format:

```typescript
jsonSchemaOutputFormat({
  type: "object",
  properties: {
    name: { type: "string" },
    email: { type: "string" },
    plan_interest: { type: "string" },
    demo_requested: { type: "boolean" }
  },
  required: ["name", "email", "plan_interest", "demo_requested"],
  additionalProperties: false
} as const)
```

The resulting type is `{ name: string; email: string; plan_interest: string; demo_requested: boolean } | null`. Because the union includes `null`, check for it before reading fields. A schema that is imported or generated gives `parsed_output` the type `unknown`.